A paid lever, in Claude API latency work, is a change that buys speed with extra money, and leading with one is a recognized failure mode. The mistake is to report the faster, more expensive configuration on its own. Without the no-extra-cost result beside it, which is the best configuration at no more than today's cost, a reader cannot see what the other changes achieved. Whenever a lever that costs money was measured, the report opens with both results side by side, each showing seconds, quality, cost per task and the number of runs behind it.